A SyntaxError results from writing `let zoomSdk` in a Zoom App's frontend script, the Zoom plugin's quick start warns. The way around it is to pick another variable name and read the SDK object from `window`:

```javascript
let sdk = window.zoomSdk;
```

This is how `public/index.html` in the Hello World Zoom App gets hold of the Zoom Apps SDK, which the page pulls in from `https://appssdk.zoom.us/sdk.js` through a script tag in its head.